To keep the speedup of fast mode in Claude Code past November 30, 2026, users of Opus 4.8 were told to move to Opus 5.5. That date was announced as the removal date, after which a fast mode request on Opus 4.8 produces an error, with no fallback to standard Opus 4.8. The announcement came with Claude Code 2.1.316 on October 31, 2026, which listed Opus 4.8 fast mode as deprecated from October 30, 2026.